To keep the history free of tool calls that have no answer, append a response only when its results are ready to follow it. This matters with async tools on the Claude Messages API, where the application may hold a `wait` call, meaning leave it unanswered, for minutes, and an error can strike in that time. Anthropic's Python example holds or collects first, starts the newly requested calls second, and writes to `messages` last. The assistant message goes in through the helper `add_response`, followed by a single `user` message with the results.

```python
def add_response(content):
    if content:
        messages.append({"role": "assistant", "content": content})
        last_results.clear()
```